Some days Kofi's Claude Code cloud sessions refuse to start. He traces the trouble to an optional linter in his startup commands, whose download occasionally fails.

Those commands are the cloud environment's setup script, the Bash script that runs before Claude Code launches, and it must exit zero. If it exits non-zero, the session fails to start, or it starts without whatever the script failed to install. For a command that isn't critical, appending `|| true` keeps an intermittent install failure from failing the script:

```bash
#!/bin/bash
apt update && apt install -y shellcheck || true
```

With this change the script succeeds even when the linter doesn't arrive, so `|| true` suits non-critical commands. Cloud sessions are part of Pro, Max, Ultra, and Team plans and of Enterprise seats that include Claude Code.